`client.Beta.Messages` is home to `NewToolRunnerStreaming`, which creates the streaming tool runner in the Claude API Go SDK. Streaming with tools is a beta feature. The runner takes over two tasks that would otherwise fall to the application: it builds each message from the stream, and it runs the tool calls that the message contains. Here `tools` is a `[]anthropic.BetaTool` and `params` is a `BetaMessageNewParams`.

```go
runner := client.Beta.Messages.NewToolRunnerStreaming(tools,
    anthropic.BetaToolRunnerParams{BetaMessageNewParams: params, MaxIterations: 5})
```